**Q: Say I request an investment committee memo but leave out the purchase price. I believe the ic-memo skill is set up to have Claude ask me for it instead of plugging in a plausible number. Correct?**

Yes. The ic-memo skill in Anthropic's anthropics/financial-services repository instructs Claude: "Ask for missing inputs rather than making assumptions on deal terms or returns". Price is one of the deal terms the skill lists, alongside structure and financing, so the instruction covers a missing price. It applies equally to the returns analysis with its base, upside and downside cases. The skill gathers inputs from the user or from prior analysis in the session, and gaps in deal terms or returns are meant to go back to the user as questions.